When a Claude Code session whose turns edited files is resumed, the changes pane opens on the same terms as it would after a first edit. The hook responsible also does the setup: it binds the engine a single time, registers the `/diff` command, and learns the git root from `vcs.detect` without running git, holding on to that root across `/clear` and `/resume`. If some other `/diff` is listed in the session, the plugin remains idle. All of this happens in the diff mod's `session.start` hook.